**Once my Zoom Contact Center chat service is initialized on iOS, how do I actually get its screen in front of the user?**

Call `fetchUI` on the service. In the Zoom plugin's Contact Center iOS patterns, part of Anthropic's knowledge-work-plugins repository, `fetchUI { vc in ... }` passes an optional view controller to the closure. The code unwraps it with `if let vc` and pushes it onto the navigation controller:

```swift
chat.fetchUI { vc in
    if let vc { self.navigationController?.pushViewController(vc, animated: true) }
}
```

The push happens only when a view controller was returned. Video and scheduled callback present their interfaces the same way, through `video.fetchUI` and `scheduled.fetchUI` with an identical closure body.